# How to defer Claude API tools while keeping the prompt cache

This procedure applies to Claude API requests that use the tool search tool, a server tool that needs no beta header, together with prompt caching.

**1. Declare tool search.** Add either `tool_search_tool_regex_20251119` or `tool_search_tool_bm25_20251119` to the `tools` array.

**2. Mark the tools to load on demand.** Set `defer_loading: true` on them. A deferred tool is left out of the initial system prompt and is loaded once tool search returns a `tool_reference` for it. The wait tool is the one tool that doesn't accept this property. The computer use and browser use toolsets (`computer_toolset_20260801` and `browser_toolset_20260801`) take it for each member tool inside `configs`, with the same value on every enabled member, and never on the entry.

**3. Place the cache breakpoint.** The `cache_control` property sets a prompt-cache breakpoint at the tool definition that carries it, and every tool supports it. Choose a tool that isn't deferred, because one tool cannot have both `defer_loading: true` and `cache_control`. On that non-deferred tool, add:

```json
"cache_control": { "type": "ephemeral" }
```

If the breakpoint goes on a computer use or browser use toolset, write it on the toolset entry and keep it out of the member `configs`. That placement suits only a toolset whose members aren't deferred.

**4. Let discovery happen.** Tool search can bring in a deferred tool partway through a conversation, and the existing cache entry stays valid. Deferring tools and caching the prompt therefore work in the same request, provided that the two properties sit on different tools.